**Q: Our agent gets a request every 20 minutes or so. I thought a prompt cache in the Claude API stuck around once written. Does it?**

Not that long by default. A cached prefix, the stored part of a request up to the cache point, lasts five minutes, and each use renews it. Requests 20 minutes apart fall outside that window.

For wider gaps, add `"ttl": "1h"` to `cache_control` to keep the prefix for an hour. In Python, caching a tools list named `TOOLS`:

```python
TOOLS[-1]["cache_control"] = {"type": "ephemeral", "ttl": "1h"}
```

The longer lifetime has a higher write price: a one-hour cache costs twice the normal input price to write. For comparison, the standard write on Claude Sonnet 5 costs 1.25 times the normal input price.